To let his internal reporting agent call the Claude API from the shell, a developer plans to hand it the team's API key. The same agent has an export step that needs human confirmation.

The shortcut would undo that confirmation. In Claude Managed Agents (beta, header `managed-agents-2026-04-01`), async tools let the agent call its tools from scripts, and a script can act with any credential that its calls can use. A script whose calls can use a Developer API key or a Claude API access token can confirm its own call. The export could then be allowed with no person involved.

The rule is to give the agent neither a Developer API key nor a Claude API access token, so that its scripts can't use one to answer their own confirmation requests.